**Just installed Claude in Chrome and I'm staring at an empty chat. What do I even ask it?**

Look at the contextual suggestions. Claude in Chrome, the extension that lets Claude read, click, and navigate websites alongside you, offers prompt suggestions and helpful tips based on the website you're visiting. Because they are tied to the current site, you have a starting point without needing to invent a request from scratch. Go to a site you use, click the Claude icon in your Chrome toolbar to open the side panel, and begin from what it suggests. The extension is available on paid plans: Pro, Max, Ultra, Team, and Enterprise.